Yesterday, novelist Ingrid switched off Claude's access to her document service in one chat because she wanted feedback on a single pasted chapter. Today she starts a fresh chat, asks Claude to pull up her outline, and finds that the service is switched off there too.

This is how a Claude connector's toggle behaves. A connector links Claude to an outside service, and turning off its toggle, found by selecting **+** in the message box, stops Claude from using it in that conversation. Outside a project, turning the toggle off also turns the connector off in new chats until it is turned back on. Ingrid's chats weren't in a project, so the setting carried forward. She selects **+**, finds the connector under **Connectors** or **Plugins**, turns the toggle on, and asks for the outline again.